The Claude Desktop configuration that administrators save in the Enterprise Admin Console, both organization-wide and per group, is stored by Anthropic and delivered to users' apps. It has no field meant for a credential other than the client secret of a Google Desktop-app OAuth client. Each request header value that an administrator saves is also part of the configuration, so secrets should be kept out of request headers.